A retailer's pricing-analysis agent reaches Claude through Amazon Bedrock's `bedrock-runtime`, and analysts want status notes when it goes silent during long tool runs. The developer wonders whether the nudge works outside the Claude API, and where the beta name goes.

The pattern of reminding a quiet agent counts silent steps and then sends a turn-scoped system message, an instruction lasting until the next user message, asking for an update. It is in beta on the Claude API, Amazon Bedrock, Amazon Bedrock (bedrock-runtime), Claude Platform on AWS, Claude Models on Google Cloud (both Anthropic managed and Google managed) and Microsoft Foundry.

On `bedrock-runtime`, the beta is sent in the `anthropic_beta` array of the request body. This JSON fragment shows that field:

```json
{
  "anthropic_beta": ["thinking-display-updates-2026-08-18"]
}
```

That beta accompanies progress updates, the `thinking` blocks that carry text when the thinking `display` field is `"updates"`.